A platform engineer at a retail chain changes settings for the coding assistant in the company's central admin screen. New laptops follow them once their developers sign in. Several older machines, which her team configured months earlier with their own enforced settings, show no change.

The earlier configuration explains it. If a computer already has any Claude Code managed setting, Claude Code on that computer ignores the Enterprise Admin Console unless those settings name your organization. A single existing managed setting is enough to trigger this. Anthropic listed the rule in its changelog on November 20, 2026, when Claude Code joined the Enterprise Admin Console in beta. For the older machines, the engineer should look at the Claude Code managed settings already in place and check whether they name her organization, since that is the condition under which the console is followed there.